**Q: "Anthropic tokens" in a Claude Code self-hosted Agent Proxy setup: meaning, and where do they live?**

The term refers to the runner and session tokens that the Anthropic API accepts directly. A runner is the pod, VM, or container that registers with Anthropic and takes a session, and a session is the Claude Code process that does the work.

The self-hosted Agent Proxy keeps the Anthropic tokens for runners and sessions in memory. By default, runners and their sessions hold different tokens, ones that work only through an Agent Proxy for their environment, and the proxy redeems a session's token for its Anthropic token on some API routes, model calls included. Some tokens also work without the proxy.